A city's recycling Q&A bot has three wrapper functions around its Claude calls, and none of them contains any networking code. A volunteer maintainer reading them asks who actually sends the request.

The wrappers are Anthropic SDK middleware, and each takes a "next handler" parameter. For most of the chain, that handler is simply the following middleware. The last middleware is the exception: its next handler sends the request with the HTTP client.

With `Anthropic(middleware=[a, b, c])` in the Python SDK, one attempt goes like this:

1. The SDK gives the request to `a`, which forwards it to `b`, and `b` forwards it to `c`.
2. The next handler of `c` sends it with the HTTP client.
3. The response travels back through `c`, `b` and `a` to the SDK.

Automatic retries repeat the trip. The bot's code receives the result after the last attempt.